A cooking-class platform streams Claude's replies from Amazon Bedrock, and its stream loop has two branches concerning the same odd frame. One drops it so that it never reaches the chat window. The other, added later by an operations engineer, copies its contents to an internal usage chart. The team is upgrading the `anthropic` Python SDK from 0.x to 1.x and needs to know what happens to each branch.

The frame is `amazon-bedrock-invocationMetrics`, and 1.x no longer yields it, because event types unknown to the SDK are skipped in Bedrock streams. The filtering branch has nothing left to filter and can be deleted. The chart branch is the real loss: code that consumed invocation metrics does not get them on 1.x. The team should treat that as a decision to make during the upgrade, and the SDK asks users who depend on these metrics to open an issue.